Whether a Claude plugin has passed Anthropic's automated validation and security scan depends on how it reached you. A file you upload yourself has not gone through those checks, and neither has a plugin from a marketplace you added by URL, so in both cases you must trust whoever supplied it. The checked plugins are the ones listed in the directory, where Anthropic validates and scans each version.